**When I look at a compliance activity, how can I tell whether a person did it or some key did?**

Check `type` inside the record's `actor` object. In Claude Compliance API activity records such as `abuse_decision_received`, each actor type brings its own identifier:

- `user_actor` has `user_id` and `email_address`.
- `api_actor` has `api_key_id`.
- `admin_api_key_actor` has `admin_api_key_id`.
- `service_account_actor` has `service_account_id`.
- `unauthenticated_user_actor` has `unauthenticated_email_address`, which is optional and may be null.

Every one of these five also includes `ip_address` and `user_agent`. They aren't the complete set of actor types returned by `GET /v1/compliance/activities`, so your code should also handle others, such as `system_actor` and `agent_actor`.